To assess a customer's request for quotation, Claude needs plant data: the constraint set and the capability profile (captured during `onboarding`) under `## Plant context`, and actual cost on comparable prior jobs from the dataset's `production_work_orders` actual-cost columns. Locating the setup comes first, using this command from the task's own folder and never a `cd` into the plugin:

```
python3 -I <this skill's folder>/../../shared/scripts/plant_setup.py find
```

Its `setup_page_first` step follows, then reading `profile_path` and any rate at `rates_path`. This is how customer-inquiry-intake, in the Claude for Manufacturing plugin, begins.